**Order of steps in the end-customer ZDR eligibility process**

The eligibility process for giving zero data retention (ZDR) to your own customers ("end customers") on Claude Platform runs in this order:

1. Check the end customers against Anthropic's criteria. One method is matching them against Anthropic's eligibility list on your own systems.
2. Separate eligible traffic from other traffic.
3. Once you have created user profiles, mark the eligible end customers.

The process applies to certain models only.